**Python SDK: how do I enumerate my Claude organization's WIF service accounts and retire an old one?**

Call `list` and `archive` on `client.organization.service_accounts`. These Admin API methods manage Workload Identity Federation (WIF) service accounts, the non-human identities that federated tokens act as, and they need an OAuth token with the `org:admin` scope. The result of `list` goes straight into a `for` loop. The `archive` method takes the `svac_` ID as its argument and returns the account, which has an `archived_at` field.

```python
client = anthropic.Anthropic()

service_accounts = client.organization.service_accounts.list(limit=20)

for service_account in service_accounts:
    print(f"{service_account.id}: {service_account.name}")

service_account = client.organization.service_accounts.archive(
    "svac_01ABCDEFabcdef0123456789XY"
)

print(f"archived_at: {service_account.archived_at}")
```

Replace the sample ID with one from your own listing.